On narrow screens, 768px wide or less, four parts of a generated dashboard rearrange themselves. `.kpi-row` shows its headline number cards two across using `repeat(2, 1fr)`. `.chart-row` shows one chart per line using `1fr`. Both `.dashboard-header` and `.filters` change to `flex-direction: column`. A single media query, `@media (max-width: 768px)`, holds all four changes, and it is the responsive breakpoint of the `/build-dashboard` skill in Anthropic's Data Analyst plugin. Its two grid rules are these:

```css
@media (max-width: 768px) {
    .kpi-row {
        grid-template-columns: repeat(2, 1fr);
    }

    .chart-row {
        grid-template-columns: 1fr;
    }
}
```